AWS-managed storage is where Amazon Bedrock puts copies of your prompts and responses for as long as you haven't connected an Amazon S3 bucket of your own. A team in this position may already see `enabled` in Bedrock, yet the label changes nothing about where the copies sit. This setup falls short of Enterprise Frontier Safeguards (EFS), the beta offering that the team is trying to turn on. It ends, and EFS starts, when the team connects its own bucket.